"No silent supplement" is a rule in the `/chronology` skill of Anthropic's litigation-legal plugin (repository anthropics/claude-for-legal). It applies when document coverage for an era of a matter is thin: fewer documents than expected for a claimed time window, a custodian whose mailbox isn't accessible, or a production that hasn't landed. The skill tells Claude to report what was found and stop. Claude is not to fill the gaps from web search, public record search or model knowledge without asking. The stated reason is that "A lawyer decides whether to accept lower-confidence sources; the skill does not decide for them."